A support engineer's log-triage agent finds lines containing "timeout", yet it misses "Timeout" and "TIMEOUT", and the isolated lines don't show what happened just before each one.

The `Grep` tool in the Claude Agent SDK for Python, which searches files with a regular expression, has optional flag inputs for both problems. `-i` makes the search case-insensitive and `-n` shows line numbers. `-B` sets how many lines to show before each match and `-A` how many after. For lines on both sides there is `context`, and `-C` is an alias for it. `-o` prints only the matched parts of each line.

```python
{
    "pattern": "timeout",
    "path": "/var/log/app",
    "output_mode": "content",
    "-i": True,
    "-n": True,
    "-B": 5,
    "-A": 2,
}
```

`-i`, `-n` and `-o` take booleans; `-A`, `-B`, `-C` and `context` take integers.